A person on a Team or Enterprise plan will not get Claude's redesigned web and desktop layout, because neither plan includes it. People on Free, Pro, Max or Ultra are eligible, although the layout arrives gradually, so it may show up for one account before another. The beta feature with this plan coverage is called the new look in Claude.